**Bringing Claude data into existing CASB, DLP, eDiscovery and SIEM tools**

A security team that already operates a SIEM (security information and event management system), a DLP (data loss prevention) product, a CASB (cloud access security broker) or an eDiscovery tool can connect Claude's records to it. Many of those vendors have already built an integration, and Get started with Claude Compliance API integrations lists them. What these integrations are built on is the Compliance API, Claude's content-carrying record.